**Q: I thought the MCP weather server's tool was called `get_forecast`. Is that the name I pass from my Java client to the Spring AI version?**

Not for the Spring AI Java server. There, a Model Context Protocol (MCP) client calls each tool by the name of its `@Tool` method, and the argument keys are the method's parameter names. The forecast tool in `WeatherService` is declared like this:

```java
@Tool(description = "Get weather forecast for a specific latitude/longitude")
public String getWeatherForecastByLocation(
    double latitude,
    double longitude
) {
    // Returns detailed forecast
}
```

The matching call from an initialized `McpClient` is:

```java
CallToolResult weather = mcpClient.callTool(
  new CallToolRequest("getWeatherForecastByLocation",
      Map.of("latitude", 47.6062, "longitude", -122.3321)));
```

Alerts follow the same pattern, with the tool name `getAlerts` and a `state` argument such as `"NY"`. The server uses MCP protocol version 2025-11-25.